A data scientist runs simulations behind a Model Context Protocol (MCP) server. Her solver reports completion as a fraction between zero and one, and she has written a helper that multiplies by 100 and rounds, believing that status updates accept whole numbers only.

The helper is unnecessary. In MCP specification version 2026-07-28, the `progress` and `total` values of a progress notification (method `notifications/progress`) MAY be floating point. A server can report 0.2, then 0.6, then 1.0 against a total of 1.0. Her first update could be:

```json
{
  "jsonrpc": "2.0",
  "method": "notifications/progress",
  "params": {
    "progressToken": "abc123",
    "progress": 0.2,
    "total": 1.0
  }
}
```

The `progressToken` repeats the identifier from the client's request. Fractions follow the same rule as whole numbers: `progress` MUST increase with each notification.